Marcus, a bootcamp student, heard that Claude Code can draw its interface in two ways. He isn't sure which one he has, and he wants to try the other with an easy way back.

The `/tui` command in the Claude Code CLI covers all of this. The two renderers are the classic one and fullscreen rendering, a research preview that removes flicker and adds mouse support.

```text
/tui
/tui fullscreen
/tui default
```

With no argument, `/tui` prints which renderer is active. `/tui fullscreen` saves the `tui` setting and relaunches Claude Code into fullscreen. `/tui default` switches back to the classic renderer. Marcus can run these inside any conversation, though Claude Code declines to relaunch when the session has a restriction it can't pass to the restarted process, such as a `--tools` allowlist.